An ambitious first-year student keeps rejecting thesis topics. He wants one that will both teach the field a great deal and apply across all of biology, and nothing his adviser suggests meets that bar.

The Optimization Function Selection skill in Anthropic's bio-research plugin (repository anthropics/knowledge-work-plugins) recognizes the category he is chasing. Its Basic Science framework has two axes, how much was learned and how general or fundamental the object of study is, and it calls projects that are high on both "Landmark." The examples it names are RNA interference and biomolecular condensates.

The skill attaches a caution: "These are rare—don't expect every project to be here." What it asks instead is that a project aim to score well on at least one axis, since a high score on either yields substantial impact. By that standard the student should check each suggested topic for one strong axis.